**Can I skip making an agent and just start a session? Claude Managed Agents, nightly job.**

No. Every session in Claude Managed Agents (beta) references a `/v1/agents` object that was created beforehand, so the order is mandatory: Agent first, Session after. An agent is the saved configuration, and a session is a run that points to it.

The two steps have different frequencies. Create the agent a single time and store its ID. Your nightly job then reuses that stored ID and starts a new session each time it fires.

| Object | Endpoint | How often |
|---|---|---|
| Agent | `POST /v1/agents` | Once |
| Session | `POST /v1/sessions` | Every run |

After thirty nights, the job should have thirty sessions and still only one agent.